**After removing a plugin installation setting I want to log what was deleted. Is there an `id` in the response I should grab?**

There is no separate ID. A successful call to Remove Plugin Installation Setting in the Claude Plugins API (`DELETE /v1/organizations/plugins/{plugin_id}/installation_settings/{target}`, for Claude Enterprise organizations without HIPAA readiness enabled) returns a `DeletedPluginInstallationSetting` object, which identifies the removal by naming the Plugin and the target. It has three fields: `type`, always `plugin_installation_setting_deleted`; `plugin_id`, the Plugin's ID; and `target`, a `PluginInstallationTarget` saying whose setting was removed. Log `plugin_id` and `target` together. A 200 response for the organization-wide setting looks like this:

```json
{
  "plugin_id": "plugin_01JyHfbRkZvD1gW7oTqXc3Ne",
  "target": {
    "type": "organization"
  },
  "type": "plugin_installation_setting_deleted"
}
```